Goony is a weekly planner plugin for Claude that, by its listing's account, both answers questions about the present moment and adjusts to changes. When a user asks "what should I do now?", Goony replies from the user's real calendar. When the user reports something that went differently than planned, such as "I skipped the gym" or "the pset took an extra hour", Goony re-plans the rest of the week.